**Manual volume cleanup: log, confirm, delete**

Manual cleanup frees the volume of a self-hosted Claude Managed Agents session that was deleted without archiving. On GKE, run these in order (other clusters use `sandboxclaims` for `sandboxes`):

```bash
kubectl -n cma logs deployment/cma-dispatcher --since=6m | grep "could not check the claim's session" | grep "403 Forbidden"
ant --base-url http://127.0.0.1:8400 beta:sessions retrieve --session-id <session-id>
kubectl -n cma delete sandboxes -l anthropic.com/session-id=<session-id>
```

The first shows the ID after `session_id`. The second needs the server's port forwarded and `ANTHROPIC_API_KEY` set, and must answer `404 Not Found` with `Session not found`. If it prints a session, stop. The third removes the files unless the reclaim policy is `Retain`.